**Seeing an organization's spend limit increase requests, newest first**

To review the spend limit increase requests of an organization as a whole rather than one at a time, a caller of the Claude API sends this request:

```
GET /v1/organizations/spend_limit_increase_requests
```

The listing is sorted most recent first, so the newest requests appear at the top and older ones follow. This beta organization endpoint is named List Spend Limit Increase Requests.